`status: "paused"` on a Claude Managed Agents deployment means that its autonomous triggers are suppressed. A deployment, created with the beta endpoint `POST /v1/deployments`, binds an agent to what it needs to run autonomously, optionally including a recurring cron schedule. Pausing does not lock the deployment completely, because manual runs are still permitted in this state. The `paused_reason` field is non-null exactly when the status is `"paused"`, and it records why:

```json
{
  "status": "paused",
  "paused_reason": { "type": "manual" }
}
```